A zero on a test case that demands retrieval, reasoning and formatting all at once does not reveal which of the three failed, because a break in any of them gives the same score. A team that only needs an overall figure for its Claude API application can accept that. A team trying to explain why one variant beats another needs cases that each isolate a single skill, which the eval health checklist for Claude Platform terms "one capability per case."